**Managing Claude Code plugins from a terminal**

Installing a plugin such as `code-review@claude-plugins-official` can be done from the shell, because the Claude Code command-line interface groups plugin management under one command with subcommands. That command is `claude plugin`, and typing the plural alias `claude plugins` is accepted too. The full line for the installation just described is:

```
claude plugin install code-review@claude-plugins-official
```